**Editor plugin, format conversion, auto-docs: one tool?**

*I maintain an internal IDE extension. Teammates are asking for two things: converting files between formats and keeping code documented without manual effort. Would Claude's text editor tool handle any of that?*

It fits all three parts of that plan. You can build the text editor tool into your IDE or other development tools, so Claude works on files within your existing workflow. You can let Claude help convert files from one format to another. You can also set up workflows in which Claude documents your code automatically, for example by adding docstrings, comments or README files.

The tool is client-side, so your extension performs the `view`, `create`, `str_replace` and `insert` commands that Claude requests through the Messages API. State file paths explicitly in prompts that involve several files.